Configure, the portable memory behind the Configure Memory plugin in the Claude marketplace, can hold memories brought over from other AI assistants such as ChatGPT. Those memories do not come in through Claude. They come in when the user sets up their account on configure.dev, so the import belongs to account setup on that site.